The Claude Tag API is the programmatic interface to Claude Tag, which is Claude working as a teammate in Slack: a person mentions Claude in a channel, and Claude replies in the thread. Through this API, an organization's own systems can change and audit Claude Tag's settings for Slack channels and workspaces, and control what Claude can access in them. That removes the need for someone to configure each channel by hand. The API is in beta and is offered only to Claude Enterprise organizations.